**Q: My Claude API user profile responses have no `external_user_details` key at all, just an `external_id` at the top. Why?**

Check which user-profiles beta header your requests send. The `UserProfile` object leaves out `external_user_details`, the block of platform-stated details about the entity, under the two legacy headers `user-profiles-2026-03-24` and `user-profiles-2026-08-18`. Both headers serve the platform's own reference for the entity, `reference_id`, as a top-level field named `external_id`. Under `user-profiles-2026-08-18` only, the account-opening time `onboarded_at` is also served, renamed `external_user_onboarded_at`. Requests follow the same split: under those two headers, Create User Profile (`POST /v1/user_profiles`) does not accept `external_user_details` and takes the top-level fields instead.